Field technicians for a wind-farm operator send large maintenance manuals from remote sites over slow connections. Small documents reach the agent, but big ones are rejected or cut off partway. The company's self-hosted Claude Managed Agents server sits behind a reverse proxy, whose size and time limits were chosen for short JSON calls.

The manuals go through the Files API, a preview feature on self-hosted servers that lets a client upload a document once and show it to an agent by ID. Proxies in front of the server must allow large, slow uploads. For the upload route, `POST /v1/files`, the proxy needs to allow 500 MB bodies and 50-minute requests.

The developer should raise both limits on that route, turn off buffering there, and set an idle timeout longer than 10 minutes. Uploads also need the `self-hosted-files-2026-12-09` beta, or the server returns a `400` error.